**Rounds, reps and judge model as cost levers**

Fewer rounds, fewer reps and a cheaper judge model are three levers that reduce the spend of an eval hill-climb loop on a Claude-powered app. Trimming the case set is a fourth. They are offered to a user who hesitates at the estimated total. Picking any of them leaves one default in place: each round runs the same cases as every other round. The set is never silently cut down to make the loop fit its budget.